**Nine attestation edits were stored yesterday and the tenth arrived today. Does the burst alert miss it?**

*All ten were made by one user within an hour, and our threshold is 10.*

Not if the rule is built as intended. The Security posture burst rule counts over every activity that you stored from the Claude Compliance API Activity Feed, so the late tenth activity joins the nine stored earlier. It alerts only for a group (one organization and user) that holds an activity stored since the rule's last run, and today's arrival makes this group eligible. The sliding window uses `created_at`, because that measures the person's pace rather than the ingestion pace of your security information and event management (SIEM) system. Deduplicate by `id` before counting.